**Q: I'm new to this and only have the Claude app on my iPhone. Could someone walk me through removing my account, tap by tap?**

In Claude for iOS it takes four steps:

1. Open the Claude app and tap "Settings."
2. Find the Account section and tap "Profile."
3. Tap "Delete account."
4. Tap "Delete" to confirm.

Before the last tap, be aware that this is permanent. You'll lose access to your conversations, projects and other saved data, and the account can't be recovered. To keep your data, export it on web or desktop first. If you're on a Pro or Max plan, cancel the subscription and wait until it lapses before you delete.